Which places can a given group use Claude in, and which connectors does that group receive? In a Claude Enterprise rollout, those places are called surfaces, and the answer is worked out per group. The groups have to exist before the question can be answered, so it waits until Structure & Identity is settled. Among the five rollout decisions, this one is called Access.